A hotel revenue manager is writing a short note for colleagues on how to reorder the bookings table in a dashboard made with `/build-dashboard`. She needs to say what a first click on a heading does and what a second click does.

In the sortable table of the build-dashboard skill, from the data plugin in Anthropic's knowledge-work-plugins repository, each header cell is styled `cursor:pointer` and calls the global `window.sortTable(field)` when clicked. Clicking a column that isn't the current sort column sorts it descending. Clicking the already-sorted column switches between `'asc'` and `'desc'`.

```javascript
if (sortCol === field) {
    sortDir = sortDir === 'asc' ? 'desc' : 'asc';
} else {
    sortCol = field;
    sortDir = 'desc';
}
```

The active column's header shows ▲ for ascending or ▼ for descending, and the other headers show no arrow. Her note can say that one click puts the largest values first and a second click reverses the order.